# Incident review: a stalled report job and a missing tool

**System.** A Python SDK worker in a Claude Managed Agents self-hosted sandbox (beta, header `managed-agents-2026-04-01`) wraps an internal reporting MCP server. The worker is the MCP client, and the server's tools are declared on the agent as custom tools.

**Finding 1: a call stalled.** The reporting server hung partway through `build_report`, and the MCP client had no timeout. Setting a timeout on the client gives a faster and clearer failure, because a hung call becomes an error result:

```python
from datetime import timedelta
from mcp import ClientSession

# read and write come from streamable_http_client(MCP_SERVER_URL)
async with ClientSession(
    read, write, read_timeout_seconds=timedelta(seconds=60)
) as mcp_session:
    await mcp_session.initialize()
```

**Finding 2: two kinds of error were confused.** Some error tool results came from real failures. When the MCP server reports a tool error, the worker posts an error tool result that the model can react to. Other errors came from `export_report`, which answered with a resource link. MCP content with no tool result equivalent, such as resource links and audio blocks, also surfaces as an error.

**Finding 3: the replacement tool was unavailable.** The server team shipped `export_report_text`, and the agent could not call it. The worker lists the server's tools once at startup and cannot add tools to a running session.

**Actions.**

1. Add the 60-second timeout to the worker.
2. Declare the changed tools again, either on the agent or on an idle session by updating the agent configuration.
3. Restart the worker after the declarations are updated.